With the last participant finished, a site administrator is clearing out the study office. She has binders, printouts and letters, and needs to know which to keep and when she may dispose of them.

Section 10.9 of a protocol drafted with the clinical-trial-protocol skill, from Anthropic's anthropics/healthcare repository, lists the records to retain:

- regulatory documents, namely the protocol, amendments, informed consent form (ICF) versions, institutional review board (IRB) approvals and FDA correspondence;
- source documents, such as medical records, lab reports and imaging;
- case report forms (CRFs), electronic or paper;
- monitoring reports;
- safety reports;
- the final study report.

After study closure, these records are archived according to the sponsor's procedures. Sites are notified when records may be destroyed, so the administrator keeps the listed items until that notice arrives.